**Key scope and the Voyage AI host**

Scope is the property of a MongoDB Atlas model API key that determines where its Voyage AI requests go. A model API key is the credential for Voyage AI's embedding models, the third-party models described in Claude Platform's embeddings guide. The general rule is that Atlas keys work with `ai.mongodb.com`, the host in URLs such as `https://ai.mongodb.com/v1/embeddings`. The exception is a key scoped to a geography, which uses the endpoint belonging to that geography.